**A copied helper breaks a crossword editor's side project**

A puzzle publisher checks crossword grids with an agent on its self-hosted Claude Managed Agents server. One editor copies the team's file-upload helper into a weekend prototype that calls the hosted Claude service, and the request is refused.

The helper carries `self-hosted-files-2026-12-09`, the beta for the preview Files API on a self-hosted server. The hosted service refuses that beta, so a client should send it only to a self-hosted server. The prototype should drop it.

The team's own code keeps the beta, because its server answers file requests that lack it with a `400` error. In the SDK, the beta is passed with each call and is not set once on the client. In Python, with `client` pointed at the self-hosted server:

```python
betas = ["managed-agents-2026-04-01", "self-hosted-files-2026-12-09"]
client.beta.files.list(scope_id=session_id, betas=betas)
```